Product counsel at a bicycle parts manufacturer suspects that a vendor's draft takes more rights in the company's designs and ideas than the deal calls for, and he wants a list of the usual ways that happens.

The /review-contract skill, part of the legal plugin in Anthropic's knowledge-work-plugins repository, lists four common intellectual property (IP) problems. One is a broad IP assignment that could capture the customer's pre-existing IP. Another is a work-for-hire provision that extends beyond the deliverables. A third is an unrestricted feedback clause, meaning a grant on suggestions or improvements, that gives a perpetual, irrevocable license. The last is a license scope broader than the business relationship needs. He can paste the contract text, upload the file or supply a URL for Claude to review. The output is not legal advice and should be reviewed by a qualified legal professional.